Confusion in a human reader signals confusion in Claude. Say you have drafted a prompt asking Claude Haiku 4.5, or a Claude 4.6 or later model, to sort support tickets into categories. Give the draft to someone from another team who has minimal context on the job, and ask them to carry it out. Wherever that person gets lost, the prompt will confuse Claude as well. Anthropic's prompting best practices present this exercise as the key test under "Be clear and direct."